### Shorter opener, same agent bill

*Cut my Claude agent's opening instructions way down, including steps it really was performing. Cost per run didn't move. Broken measurement?*

Possibly not, since the result matches a measured case. When an agent's per-run cost is bound by turn count and context growth, opener text is not where the money goes, and trimming it leaves the bill unchanged. In that case two kinds of instruction were deleted together. A forced-reasoning ritual had been fully ignored by the model under test, while a plan-file instruction had been obeyed in 17 of 20 runs. Deleting all of it saved nothing, so even instructions that are followed may not drive cost. Check your turn counts and context growth per run.